Hana is building a scheduled job for a travel agency's site. It downloads the list of IP addresses that Anthropic's hosted browsers use and feeds them to the firewall. She has been inferring the file's structure by reading it and wants a proper technical description.

The file is https://claude.com/.well-known/sail. Under Claude-Agent it lists the addresses for agentic browser use, meaning tasks that some Claude products, including Claude Duet, complete in an Anthropic-hosted browser at a user's direction. Technical details on the publication format, along with considerations around using it, are in draft-kelley-webbotauth-sail-00.

That draft is not yet a standard, so it may evolve over time, and Hana shouldn't treat the format as fixed. Her automated job otherwise matches what Anthropic recommends, since the addresses themselves may change and shouldn't be hardcoded.